**The `/ecs/claude-gateway` log group**

`/ecs/claude-gateway` is the CloudWatch log group that receives the stderr of Claude apps gateway in the worked AWS example on ECS Fargate. Claude apps gateway is the private HTTPS endpoint through which developers' Claude Code sessions reach Claude models. Its stderr carries two kinds of output, audit events and operational logs, so both land in this group. The example creates the group right after the ECS cluster:

```bash
aws ecs create-cluster --cluster-name claude-gateway
aws logs create-log-group --log-group-name /ecs/claude-gateway
```

This setup is a working example for customer-managed infrastructure rather than a supported production deployment.